Ingrid, a backend engineer, keeps her codebase on a cloud VM. To get help from Claude Code she has been copying files down to her laptop and uploading the edits again.

The **SSH** environment in the Claude desktop app's **Code** tab removes the copying by connecting to a remote machine, such as her own server, a cloud VM, or a dev container. She adds a connection first, then selects it in the environment selector under the prompt box. On the first connection, Desktop installs Claude Code on the VM automatically. A running task can keep going while Desktop is disconnected, with one caution: when a Claude account is used, the task can stop once its sign-in expires. The Code tab needs a Pro, Max, Ultra, Team, or Enterprise subscription.